A freelance translator means to cap each agent session at twenty-five dollars and types "25" into her Terraform file. A friend reviewing it points out that she has actually asked for twenty-five cents.

In the `anthropic_beta_deployment` resource of the Anthropic Terraform provider, the cap on a session's list cost is `budget.limit.max_list_cost`, and its required `amount` is counted in minor units of the currency. For US dollars that means cents. The value is an integer decimal string with no leading zeros: "2500" is $25.00, "500" is $5 and "50" is fifty cents. It is a string rather than a number so that no float rounding is ever applied, which is why it goes in quotes.

Her corrected setting:

```terraform
max_list_cost = {
  amount   = "2500"
  currency = "USD"
}
```